**A slash command that doesn't wait for Claude**

While Claude Code is halfway through a long task, Fatima, a data analyst, often wants to run one small routine of her own. Asking Claude to do it means spending a turn on something that needs no reasoning, so she switches to another terminal instead.

She can add the routine as a command in a mod. A mod is a Claude Code plugin made of JavaScript or TypeScript event handlers that run inside Claude Code. It can add a `/command` that runs the mod's function at once. No Claude turn is involved, and the command works even while Claude is busy. To build it, Fatima can tell Claude in a session what the command should be called and what it should do, and Claude writes the mod; she can also write it herself.